Does a long-running agent session need to be stopped so that it notices a changed or removed credential? In Claude Managed Agents (beta) it does not. A rotation, an archival or a deletion of a credential held in a vault reaches running sessions without restarting them. The mechanism is credential re-resolution, which happens on a periodic basis both while a session is active and across the vault's lifecycle.